A built-in AI chatbot is one of four components that a Claude marketplace listing names for a customer service helpdesk; the other three are ticketing, automations and mobile apps. The helpdesk described this way is Chatway's. That description appears on the page for the plugin that brings Chatway support management into Claude, "Omnichannel Customer Support - Chatway".